A workflow run by a coordinator may contain one subtask that demands heavy collaboration. A common answer is to keep orchestrator-subagent for the workflow as a whole and give that subtask shared state, a persistent store its agents read and write directly. A different system may need events routed and each event type handled by its own workers; it can pair a message bus for the routing with workers in the style of agent teams. Both hybrids come from Anthropic's April 2026 post on multi-agent coordination patterns.